**Questions and answers: reading the results of issue #22**

*What was issue #22?*
It was the most recent successful run recorded in the ONBOARDING.md guide of the Long-Horizon Coding Agent Demo (`anthropics/riv2025-long-horizon-coding-agent-demo`), an archived AWS re:Invent 2025 project whose agent builds apps from GitHub issues. All 54 of its 54 tests passed.

*How were the tests distributed?*
Frontend accounted for 38, infrastructure for 7, backend for 6 and shared code for 3.

*What did the guide's author make of that split?*
The author called frontend the most thoroughly tested area and considered shared and infrastructure under-tested. The author's observation was that the agent tends to write more frontend tests when given freedom. The guide lists the agent's model as `us.anthropic.claude-opus-4-6-v1`.

*What do the infrastructure tests check?*
They are Jest tests that the agent generates in `infrastructure/test/`. They run `cdk synth` and check the CloudFormation output.

*What kinds of testing does the project have overall?*
It has three layers: end-to-end Playwright smoke tests for the harness (the system that runs the agent), tests of the generated app that the agent writes while building it, and the agent-generated CDK infrastructure tests.

*Where are the agent's tests stored?*
They go into the generated app on the `agent-runtime` branch and are not committed to the harness repository. The guide names two other branch conventions: `issue-N` for alternative per-issue branches and `kb/improved-harness` for the active harness branch. Its code conventions are snake_case for Python functions and variables, PascalCase for Python classes and TypeScript/React components, and camelCase for TypeScript/React functions.